# Configuration review: a managed MCP server for a DoD tenant

**Proposed change.** Add a managed MCP server to Claude Desktop on 3P for a Microsoft Entra DoD tenant. The entry's `oauth` object sets `tenantId`, `clientId`, and `scope`, plus this field:

```json
"authFlow": "broker"
```

**Review: changes requested.**

That combination is the right one for a commercial or Microsoft 365 GCC tenant, where it sends sign-in through the OS identity broker, the operating system's Microsoft sign-in component. It won't work here. For managed MCP servers, as for Microsoft Foundry, gateway, Amazon Bedrock, and Workforce Identity, Claude Desktop directs the broker to `login.microsoftonline.com`. DoD and GCC High tenants use `login.microsoftonline.us`.

Please switch the entry to the system browser:

- Remove `authFlow` and `tenantId`; both must be unset.
- Keep `clientId` and `scope`.
- Add the authorization server beside them:

```json
"authorizationServer": ["https://login.microsoftonline.us/TENANT_ID/v2.0"]
```

- Register the loopback redirect URI.

One consequence needs checking with the network team. The broker removes the need for a `localhost` or `127.0.0.1` loopback redirect on the device, which some network policies block. This entry can't have that benefit, so confirm that no such block applies. The broker's other advantage of this kind is that Conditional Access policies blocking the device-code authentication flow don't affect it.

The tenant limit doesn't call for the same change to the local Microsoft 365 connector. That connector is exempt, because it signs in at whichever host its `azureCloud` setting selects.